Removing only the API key from a script's surroundings doesn't close the approval gap in a Claude Managed Agents session (beta). A Claude API access token, or the cloud credentials that a self-hosted worker holds, also lets the script send the event that allows its own tool call. That event is `user.tool_confirmation`. The TypeScript reference custom tool loop honors whichever confirmation for the call is processed first, from any sender. Hiding every one of these credential types from scripts is the first-choice protection.